**My agent starts at home but gets refused on my work machine. What do these codes mean?**

*Same TypeScript Agent SDK code in both places. At work I've hit `provider_not_allowed` and, on another run, `sideload_flags_disabled`.*

Both are values of `startup_failure_reason`, the result field that says why Claude Code refused to start, and both point to managed settings on that machine.

`provider_not_allowed` means managed settings list the API providers this machine may use, and your session is set up for a provider that isn't on the list, or for an endpoint the settings don't pin. This value requires Claude Code v2.1.285 or later.

`sideload_flags_disabled` means a flag or launch option violates the managed `disableSideloadFlags` setting. It requires TypeScript Agent SDK v0.3.331 or later and Claude Code v2.1.331 or later.